To cover several stocks from one conversation, an agent system can assign a separate filing analyst to every ticker. Those analysts hand parts of the work to sub-agent specialists, get graded against an outcome rubric, and record their findings in a persistent memory store that they all share. The agent that staffs them is the head of research, the user's chat partner in The Research Desk, a Claude Managed Agents workshop app. It dispatches analysts by calling a custom tool that the app's server carries out, and a scheduled deployment produces a memo every week.